**Showing users how Claude reached a search-backed answer**

Users can follow Claude's path to an answer when the interface exposes the pages behind it. One such screen has six nih.gov cards at the top and then a paragraph ending in an inline reference to ncbi.nlm.nih.gov. To build this from a Claude API response, list the search results first, print text blocks as ordinary content, and place each citation within the text, giving its domain, page title, URL and quoted passage. The blocks returned by the built-in web search tool are designed for this arrangement.